**Q: I put `multiagent` with workflows enabled into my Claude Managed Agents config. Am I done, or is there more to set up?**

Two pieces remain. The config entry is the first of three steps for dynamic workflows, the Claude Managed Agents feature for jobs that need more than one agent. Check that yours matches this:

```yaml
multiagent: {type: "multiagent_20261001", workflows: {type: "enabled"}}
```

Second, add a line to the agent's system prompt that states which kinds of tasks call for a workflow run, for instance tasks that cross-check many sources.

Third, give the session a budget. Every agent that takes part in a workflow run uses tokens, which is why a session with dynamic workflows needs one. The budget amount is expressed in cents, so "500" means $5.